**I thought Core Maintainers only signed off on Working Group charters and that MCP Interest Groups approved their own. Who actually wrote and approved them?**

Core Maintainers reviewed and approved both kinds. In the transition defined by SEP-2149, the Model Context Protocol (MCP) group governance proposal created 2025-01-15, Working Group charters and Interest Group charters alike went to Core Maintainers, one of the org-wide roles on the MCP contributor ladder.

Drafting belonged to each existing group's own leadership: Leads for Working Groups and Facilitators for Interest Groups. They had 8 weeks from the SEP's acceptance to produce a charter conforming to its template. Interest Groups did have lighter requirements in other areas, with no formal decision authority, deliverables tracking or quarterly reporting, but charter approval applied to them too.